Sometimes a Java application supplies its Claude API key in code and does not read it from the environment. The Anthropic Java SDK accepts the key directly while the client is being built, as shown here with the placeholder value `"my-anthropic-api-key"`:

```java
import com.anthropic.client.AnthropicClient;
import com.anthropic.client.okhttp.AnthropicOkHttpClient;

AnthropicClient client = AnthropicOkHttpClient.builder()
    .apiKey("my-anthropic-api-key")
    .build();
```

This manual route runs through `AnthropicOkHttpClient.builder()` and its `apiKey()` method.